HTTP status 409 on UpdateAgent (`POST /v1/agents/{agent_id}`) signals a version mismatch in the Claude Managed Agents beta. UpdateAgent changes a saved agent configuration, and it performs this check when the request supplies `version`, a value of 1 or greater. The technique is optimistic concurrency: the client states which version it expects, and the API returns 409 if that version does not match.

```
POST /v1/agents/agent_abc123
anthropic-beta: managed-agents-2026-04-01

{"version": 2}
```

The body above shows only the `version` field. A request that omits it is unconditional, and the last write wins.